Which ID goes where? A developer writing a runbook for a translation-memory service has two identifiers on a sticky note, one starting with `uprof_` and one with `clid_`, and needs a shell command that stops a departing agency from being billed.

The Claude API unlink endpoint for Linked billing takes both. The customer's user profile ID (`uprof_…`) goes in the URL path, and the app's client ID goes in the JSON body as `oauth_app_id`:

```bash
curl https://api.anthropic.com/v1/user_profiles/uprof_01HV9Z/unlink \
  -H "authorization: Bearer $ANTHROPIC_AUTH_TOKEN" \
  -H "anthropic-version: 2026-10-21" \
  -H "anthropic-beta: user-profiles-search-2026-08-30" \
  -H "content-type: application/json" \
  -d '{"oauth_app_id": "clid_01ABcDeFgHiJkLmNoPqRsTuV"}'
```

`ANTHROPIC_AUTH_TOKEN` holds the access token of the app's operator service account. The call ends every connection of that app on the profile. It is part of Claude Platform OAuth, a beta whose endpoints and parameters can change and which might not suit production use.